**Reading what a mod saved**

Ravi's Claude Code mod saves a count with `$.store`. To confirm the save worked, he has been pressing the button in a live session and reopening the pane later to see whether the number survived.

A test can watch the saves directly by stubbing the store. A stub is a handler, registered with `on`, that answers in Claude Code's place. Backing the `store.get` and `store.set` events with a `Map` gives the test a place it can read after the mod has written:

```typescript
const saved = new Map<string, unknown>()
on('store.get', ($, e) => ({ value: saved.get(e.key) }))
on('store.set', ($, e) => {
  saved.set(e.key, e.value)
  return { value: undefined }
})

// after mounting the pane with $.ui.mount and pressing the button twice
expect(saved.get('count')).toBe(2)
```

This code goes inside a `test()` body imported from `claude-code/testing`, in a file ending in `.test.ts`, and runs with `claude plugin test`.